"Remote managed settings failed to load" is a Claude Code configuration warning. It concerns server-managed settings, which an organization's administrator maintains on a server and Claude Code fetches. Claude Code shows the warning when the session is eligible for those settings and one of two things went wrong: the fetch failed, or the server's response couldn't be applied. The warning is visible in interactive sessions and in the Code tab of Claude Desktop.